**When connecting to our hosted browser fails, my driver returns the exception text as the tool result, session URL included. It's only an address, right?**

Treat it as a secret, because a hosted session's connection URL can contain a key. A driver for the beta browser toolset in the Claude Python or TypeScript SDK should keep two values private: the provider's API key and the session's connection URL. Neither belongs in logs, in tool results, or in error text.

Your failure path puts the URL into a tool result through the error message. Replace it with wording of your own, such as "Could not connect to the browser," and check that your log lines don't print the URL or the key either.